`PluginVersion` is the object returned by Create Plugin Version (`POST /v1/organizations/plugins/{plugin_id}/versions`) in the Claude Plugins API. Its `type` is always `plugin_version`. It has `id`, `plugin_id`, an RFC 3339 `created_at`, `description`, `display_name`, `manifest_version` and `release_notes`. `components` is null when not enumerated, `content_scan` null when not scanned, and `created_by` null when not recorded. `reach` states how far the version reaches: `remote`, `privileged`, `contained` or null. Only Claude Enterprise organizations without HIPAA readiness can use the API; Claude Console organizations cannot.